To turn a new C# console project into the Model Context Protocol (MCP) quickstart weather server, two dependencies have to come from NuGet: the MCP SDK itself and .NET Hosting. The SDK is published under the package name `ModelContextProtocol`, while hosting comes from `Microsoft.Extensions.Hosting`. Installing them is the last setup step before editing `Program.cs`.

```bash
# Add the Model Context Protocol SDK NuGet package
dotnet add package ModelContextProtocol
# Add the .NET Hosting NuGet package
dotnet add package Microsoft.Extensions.Hosting
```